**Connectors in unified Claude**

**Customize > Connectors** (claude.ai/customize/connectors) is where you connect apps such as Google Drive, Gmail, Microsoft 365, or Slack to Claude. If your sidebar shows **Plugins** or **Explore** instead, connect them there. In the unified Claude experience, where chat and Claude Cowork share one conversation, connected apps are available during a task so Claude can look up the files and messages it needs. Unified Claude runs on Pro, Max, and Ultra plans, and on Team and Enterprise plans where **Chat and Cowork unified** is turned on.